Owen has to show an agent-built project tracker at a team meeting, and he does not want to present a series of blank lists. He asks how to get the app to arrive with believable content already in it.

The last section of `prompts/BUILD_PLAN_TEMPLATE.md`, in the archived anthropics/riv2025-long-horizon-coding-agent-demo repository, is meant for this. Called `<sample_data>`, it asks the author of a project's `BUILD_PLAN.md` to provide realistic sample data that the agent should seed into the application, meaning load as starting records. The template gives two reasons: the data helps with testing, and it makes demos look realistic.

It also sets the coverage: "Include sample values for each entity type." An entity is a kind of record the application manages, defined earlier in `<core_data_entities>`. Since Owen's tracker has projects and issues, he supplies plausible values for both.